`ListComplianceActivities` and `RespondToAccountComplianceReviewCase` are two compliance permissions in the `aws-external-anthropic` IAM namespace of Claude Platform on AWS. The first is a read and authorizes `GET /v1/compliance/activities`. The second is a write and authorizes `POST /v1/compliance/review/cases/{id}/respond`, where `{id}` identifies the review case. CloudTrail classifies both as Management events, meaning control-plane operations, as opposed to the high-volume Data events used for inference.